**Where a long style guide belongs**

Nadia edits a trade magazine. She has been feeding her twelve-page style guide to Claude paragraph by paragraph in the editorial Slack channel, asking it to remember each part, and she adds a daily note about which articles moved forward.

Claude Tag memory is a poor home for both. Saved instructions should be short, because long entries crowd out everything else, and memory works best holding stable facts, not a running log of events.

Longer playbooks, such as a runbook, style guide, or review checklist, belong in a repository Claude can read, or linked in the channel, instead of being re-described in memory. The documents that onboard a person to a team work as context the same way. Nadia links the style guide in the channel, stops logging daily progress, and keeps memory for brief stable facts such as who approves headlines.